**We want to tag each agent with owner, team and ticket number, plus a short blurb. Is there a spot for that?**

Yes, Claude Managed Agents gives `agents.create()` two optional fields for annotation. The blurb belongs in `description`, a string of up to 2048 characters. The tags belong in `metadata`, an object of arbitrary key-value pairs limited to 16 pairs, with keys of at most 64 characters and values of at most 512. In TypeScript:

```ts
const agent = await client.beta.agents.create({
  name: "Coding Assistant",
  model: "claude-opus-5-6",
  description: "Reviews pull requests for the payments team.",
  metadata: { owner: "dana", team: "payments", ticket: "PAY-42" },
});
```

Your three tags leave 13 of the 16 pairs free.